**/goal and /goal clear in Claude Code**

`/goal` in Claude Code takes a description of the finished state after the command. One example:

```
/goal all tests in src/billing pass, and the type checker reports zero errors
```

Claude works across turns until an evaluator that reads the transcript confirms both conditions. `/goal clear` cancels the goal:

```
/goal clear
```